Two graders differed on whether showing elapsed time hurt a Claude Opus 5.5 agent's accuracy on expert-written questions. Claude Opus 4.6 found a drop of 1.9 points, while Claude Opus 5 found 0.9 points, which was not a clear change. The changes, a sentence that time matters and a clock of elapsed seconds, saved 9% of cost and 14% of time on the typical question for a single agent at `medium` effort on the Claude API. The benchmark was Humanity's Last Exam (HLE).